A developer tagging a large catalog of furniture listings with the Claude API has built a scheduler around the clock. It sends requests until it is refused, sleeps until the top of the next minute, then sends a large batch of calls on the assumption that the allowance has just been restored in full.

That assumption does not match how the Claude API limits traffic. The API uses the token bucket algorithm, in which capacity is replenished continuously, up to the organization's maximum limit. It is not reset at fixed intervals, so the start of a new minute has no special meaning.

Two changes follow for the scheduler. It can drop the wait for a minute boundary, because capacity returns gradually. It should also not count on long idle periods to bank extra room, because replenishment stops at the maximum. A steady stream of tagging requests suits this design.